**What does the payload look like for "build this, and check it against my uploaded rubric"?**

My rubric file is already uploaded. I also want confirmation that the Claude Managed Agents session got the request.

**Answer:** Send a `user.define_outcome` event, which initiates an outcome: a described goal that a grader evaluates against the rubric.

```json
{
  "type": "user.define_outcome",
  "description": "Build a DCF model for Costco in .xlsx",
  "rubric": { "type": "file", "file_id": "file_01..." },
  "max_iterations": 5
}
```

The event is echoed back on receipt, which gives you the confirmation. The echo adds a `processed_at` timestamp and an `outcome_id`. SDK casing varies: Java uses `processedAt` and `outcomeId`, PHP `processedAt` and `outcomeID`, and C# and Go `ProcessedAt` and `OutcomeID`. Outcomes are in beta (header `managed-agents-2026-04-01`).